Of the two setup subcommands for MCP tunnels on Claude Platform (research preview), `setup renew-cert` has the narrower job. It takes the stored CA, signs a new server certificate with it, and makes no API calls. `setup init` covers full provisioning, which includes generating a CA, registering it and retrieving the tunnel token. Choose `renew-cert` when the server certificate is the only thing to replace.

```bash
docker compose run --rm setup renew-cert --output dir:/path
```